**Permit answers that point to the exact rule**

A backcountry hiking planner has Claude read national park permit pages from links that users paste. The developer added "quote your sources" to the prompt and scrapes quotation marks out of the reply, which breaks often.

Claude Platform's web fetch tool, which retrieves full webpages and PDFs, can produce citations to specific passages of the documents it fetched. They are disabled by default. This differs from the web search tool, where citations are always on, so a developer used to search has to opt in. In a Messages API request with the Python SDK:

```python
client = anthropic.Anthropic()

response = client.messages.create(
    model="claude-opus-5-6",
    max_tokens=4096,
    messages=[
        {
            "role": "user",
            "content": "Do I need a permit to camp overnight? https://example.com/permits",
        }
    ],
    tools=[
        {
            "type": "web_fetch_20250910",
            "name": "web_fetch",
            "citations": {"enabled": True},
        }
    ],
)
print(response)
```

The `citations` setting is not available for web fetch on Claude Managed Agents.